Tomás, an IT manager at a publishing house, made a mistake in one entry of the company-wide Claude Code configuration. He fears that the whole policy is now void, or that staff will be asked to approve the broken entry.

Neither happens when only part of the payload is bad. With server-managed settings, which Anthropic's servers deliver to Teams and Enterprise organizations, Claude Code v2.1.169 or later checks the payload against its schema. If part of it fails, Claude Code surfaces a validation error and applies every remaining valid setting. Some keys fall back to a stricter value when invalid.

The security approval dialog, which some interactive sessions show before applying settings such as shell commands, evaluates the salvaged payload. A stripped invalid entry is never presented for approval and never executes. Tomás still needs to correct the entry in the console for it to take effect.